**`400` errors after rolling a gateway back**

Developers using Claude Code can see requests fail with a `400` after their Claude apps gateway is rolled back to a version older than v2.1.327. The affected requests are ones that still send a group, and they recover once the sign-in renews or the developer runs `/login`. Operators prevent this by pausing mid-rollback: after taking out the `admin.billing_group_tag` key and redeploying, they let the time set in `session.ttl_hours` elapse, and only then switch to the older version.